A Claude Enterprise MCP tunnel with three routes needs all three hostnames covered by the server certificate, if you issue that certificate yourself. You can name each route's hostname as its own DNS name, for three entries, or write the single wildcard `*.<your-tunnel-domain>`, which covers every route. Listing only two of the hostnames without the wildcard falls short. The field that holds these names is the Subject Alternative Name.